**My tutorial picks a thinking budget. Should I copy it for Sonnet 4.6?**

*A tutorial I bookmarked turns on extended thinking in the Claude API with a fixed `budget_tokens` number. I'm starting a TypeScript project on Claude Sonnet 4.6. Is that still the way?*

Skip the fixed budget. On Fable / Mythos 5/5.1/5.2, Opus 4.6+ and Sonnet 4.6+, the recommended mode is adaptive thinking, which you request with `thinking: { type: "adaptive" }` and no token budget:

```typescript
const response = await client.messages.create({
  model: MODEL_ID, // your Sonnet 4.6 model id
  max_tokens: 16000,
  thinking: { type: "adaptive" },
  messages: [{ role: "user", content: "What is 27 * 453?" }],
});
```

The `budget_tokens` parameter is deprecated on Sonnet 4.6 and Opus 4.6. On Fable / Mythos 5/5.1/5.2, Opus 4.7+ and Sonnet 5+ it is removed and returns a 400.